Devon runs internal tooling at a game studio. He read that API keys lost the default ability to invite members to a Claude Console organization on January 7, 2027, yet his nightly invite job, which uses an API key, never stopped working. He wonders whether he can ignore the change.

There is an explanation, and it needs a follow-up. To keep existing scripts running, Anthropic turned on a setting that lets API keys perform sensitive actions, such as inviting members, for most Claude Console organizations whose keys had recently performed them. Devon's studio is probably one of those. The setting reaches further than invitations: it also lets API keys manage admins. Devon should ask an admin of the organization to check the setting. For sensitive actions, an access token is the credential to use in place of an API key.